# Troubleshooting the Claude for Microsoft 365 add-ins across apps

**No connected-app indicator shows in the sidebar.** These indicators appear only after cross-app mode is enabled and another Excel, PowerPoint, Word or Outlook session is linked. Open Settings in each Claude add-in and look at "Let Claude work across files". Team and Enterprise plans start with it off, while Pro and Max plans start with it on.

**It works on one computer but not on another.** That toggle is stored per device. Turn it on in every host that you want to coordinate from.

**The add-in setting is not the cause.** On Team and Enterprise plans, organization owners decide whether members have this capability. Ask an owner to check "Let Claude work across apps" under Organization settings, Products, Office Agents. The name differs by one word from the add-in toggle: the organization setting says "apps" and the add-in setting says "files".

**Claude will not fetch a workbook from a folder or start a new deck.** This is a limit of the feature. Claude coordinates multi-file tasks automatically and writes directly to workbooks, presentations, documents and email threads, but only to those currently open. It cannot create, open, close or switch files directly, so open the source and the target yourself first.

**Chat history or uploaded skills have disappeared on Windows.** After the September and October 2026 Microsoft 365 updates on Windows, some users found their chat history and uploaded skills missing from the Claude add-in. Anthropic was working with Microsoft to solve the issue.